Before an agent can call an Agent Skill script correctly, it has to find out what the script does and which options it takes. Three things cover that need: a short description, a list of the flags and a few usage examples such as `scripts/process.py --format csv --output report.csv data.csv`. Brevity matters, because whatever is printed shares the agent's context window with the rest of its working material. The place for this information, and the agent's main route to learning the interface, is the script's `--help` output.